# Client View and Component View Compared: Zoom Meeting SDK for Web

The Zoom Meeting SDK for Web offers two views. Client View code calls the `ZoomMtg` object, and Component View code calls a `client` object. The common-issues guide of the partner-built Zoom plugin in the `anthropics/knowledge-work-plugins` repository records several points where they diverge.

**Event names.** Component View's `client.on()` does not respond to the names in the middle column below; a callback registered under one of them never triggers.

| Event | Name that fails in `client.on()` | Component View name |
|---|---|---|
| Status or connection | `'onMeetingStatus'` | `'connection-change'` |
| User joins | `'onUserJoin'` | `'user-added'` |
| User leaves | `'onUserLeave'` | `'user-removed'` |

**Safari screen sharing.** Client View needs Safari 17+ with macOS Sonoma before the screen share option appears. Component View works with earlier Safari versions, so switching to it is one fix; sending users to Chrome or Edge is the other.

**Debug logging.** Both views accept the same flag, on different calls:

```javascript
// Client View
ZoomMtg.init({
  debug: true,  // Logs to console
});

// Component View
client.init({
  debug: true,
});
```

On mobile, the guide suggests vConsole.

**Container element.** Component View receives a container through `zoomAppRoot`. If that element is not ready, initialization fails with "Cannot read property of null". A lookup such as `document.getElementById('meeting')` might return null, so in React the guide attaches a `useRef` to the container div and calls `client.init({ zoomAppRoot: containerRef.current })` inside `useEffect` once the ref is set.